Full screen mode gives an MCP App, an interactive interface that appears within a Claude conversation, an immersive space for complex interactions. It fits data visualizations and dashboards, detailed analysis tools, and document editing. It's also meant for content that benefits from the user's focused attention, and for rich tasks that need more room than an inline placement in the conversation can offer.